To have your own key in effect from a workspace's very first request on Claude Platform or Claude Platform on AWS, create a new workspace and attach the key before sending traffic. An active workspace offers no such timing: the key may need as long as a day, and whatever gets written in the interim is left under Anthropic's key. That gap is why a fresh workspace is Anthropic's recommendation for customer-managed encryption keys (CMEK).